**Decision guide: getting a second reviewer on Claude Tag pull requests**

Claude Tag opens pull requests from a Slack channel or a DM with Claude as the author. GitHub's rule that nobody approves their own pull request therefore binds Claude, and the person who asked for the change is free to approve it. On a branch requiring one approving review, that person can approve and merge alone.

**Is one person enough?** If so, leave the branch as it is. If a second person should see Claude's work before it merges, require that review in GitHub. Both options below are set in a branch protection rule or ruleset on each branch Claude opens pull requests against.

| | Require two approving reviews | Require a custom status check |
| :- | :- | :- |
| Where it comes from | GitHub's built-in setting | You build and maintain it |
| Which pull requests it holds | All of them, including those from people | Only Claude's |
| Choose it when | Two approvals are acceptable for everyone | People's pull requests should keep their current rules |

The custom check can be a GitHub Actions workflow. It fails on pull requests authored by `claude[bot]` until two people have approved, and it passes on pull requests that people open. On GitHub Enterprise Server, where you create your own GitHub App, match that app's `<slug>[bot]` login instead.

**Whichever you pick,** also turn on dismissing stale approvals when new commits are pushed. Without it, an approval given to earlier code can carry over to a later push.